**Q: So once my Zoom App is in Collaborate mode, how do I actually keep everyone's data in step? Are there a few standard ways to do it?**

The Zoom plugin for Claude, in Anthropic's `knowledge-work-plugins` repository, describes three state synchronization patterns in its Collaborate mode guide.

1. **Server relay with Socket.io.** Clients send changes through a server, which acts as the source of truth. The guide calls this best for apps with a backend.
2. **SDK message passing.** App instances message each other directly with the Zoom Apps SDK's `connect()` and `postMessage()`, and no server is needed.
3. **CRDT with Y.js.** The Y.js library syncs shared state with conflict-free resolution, which the guide calls best for collaborative editing such as text and whiteboards.